**I'm on Linux. Why would Claude Code care about removing something that's just backslashes?**

The reason comes from Windows, but the rule isn't limited to it. Git Bash on Windows interprets a lone backslash as the root of the current drive, so a command like this one can target a whole drive there:

```bash
rm -rf "\\"
```

Claude Code counts any `rm` or `rmdir` target made up only of backslashes as a critical path, one of the locations it protects from those commands. It applies the check on every platform, which is why you see it on Linux as well.